**Q: New to this provider. What do I actually get back for each workspace from `anthropic_beta_claude_tag_slack_workspaces`?**

Each entry in the `items` list of this Anthropic Terraform provider (public beta) data source describes one Slack workspace set up in Claude Tag through six read-only attributes:

- `id` is the workspace's identifier, starting with `slws_`.
- `created_at` is the time the workspace was set up.
- `updated_at` is the time Claude Tag's record of it last changed.
- `settings` holds what the workspace stores or, with the `include_inherited` argument, what applies in it.
- `slack` holds Slack's own identifier for the workspace.
- `sources` gives, for each setting, the settings level that its value comes from.